# Design note: where the GitHub token lives in Claude Managed Agents

Mounting a repository in a Claude Managed Agents session means adding a `github_repository` resource with three required fields: `type`, `url` and `authorization_token`. The last one is a GitHub Personal Access Token (PAT) with access to the repository. Because the agent runs code inside the session container, the handling of that token matters.

**The token stays outside the sandbox.** The platform never puts `authorization_token` in the container. When the agent runs `git pull` or `git push`, or makes a GitHub REST call against the attached repository, the request travels through an Anthropic-side git proxy. The proxy adds the token only once the request has left the sandbox. As a result, nothing running in the container can read the token or send it elsewhere, and that includes scripts the agent wrote itself.

**The API does not return it.** Responses never echo the token, so an application that needs the value again has to keep its own copy.

**Permissions set the ceiling.** Hiding the token does not change what it authorizes. For fine-grained PATs, `Contents: Read` permits cloning only, and `Contents: Read and write` is the level for pushing changes and creating pull requests. An agent that only studies code can work with the narrower level.

**The token can be replaced mid-session.** A running session accepts a new token through this call:

```ts
client.beta.sessions.resources.update(resource_id, {session_id, authorization_token})
```

The `resource_id` argument is the resource's `id`, which comes back when the session is created and also from `resources.list()`.